# Two clocks in a Claude async tool loop

A program that uses async tools on the Claude Messages API runs slow work in the background and reports the outcome later as a *late result*. The feature needs a model that supports async tools. Anthropic's Python tutorial loop (`claude-opus-5-6`) blocks in two situations, and each has its own time limit.

**The hold clock.** A response may contain nothing except calls to the `wait` tool. If background work is in progress, the loop *holds* the wait call: it leaves the call unanswered until a running call finishes or the limit passes. The answer and the late results then travel in one message. With nothing running, the answer goes out at once. The limit is the smaller of the tool's `max_wait_seconds` and any integer `timeout_seconds` in the wait input. It stays 0 if any call isn't a `wait` call:

```python
MAX_WAIT_SECONDS = 600  # passed as max_wait_seconds on the wait_20261101 tool

limit = 0
if all(call.name == "wait" for call in calls):
    limit = MAX_WAIT_SECONDS
    for call in calls:
        timeout = call.input.get("timeout_seconds")
        if isinstance(timeout, int):
            limit = min(limit, timeout)
```

An expired hold doesn't stop the loop. The wait call gets a `tool_result` reading "No news. The wait ended after N seconds." The other two wordings are "A result arrived." when late results are ready and "No call is running." when nothing is in progress.

**The idle clock.** Claude can also end its turn while a call is still running. The loop then allows up to 30 minutes (`MAX_IDLE_SECONDS = 1800`) for a call to finish, sends the late results, and carries on. Expiry of this clock ends the loop. A turn that ends with no running call ends the loop too.